# How to get an `org:admin` token in your terminal with the `ant` CLI

The Claude Admin API endpoints that manage Workload Identity Federation (WIF) resources require an OAuth bearer token with the `org:admin` scope. These steps produce one from your own login. Install the latest version of the `ant` CLI, and open a shell that you reserve for administration, because the commands alter environment variables and your requests must come from the same shell.

```bash
ant profile list
unset ANTHROPIC_API_KEY
ant auth login --profile admin --admin
export ANTHROPIC_AUTH_TOKEN=$(ant auth print-credentials \
  --profile admin --access-token)
```

1. **Record the active profile.** The listing marks it with an asterisk. Write it down so that you can return to it.
2. **Clear the API key.** The SDK and the CLI choose `ANTHROPIC_API_KEY` over the token as long as the variable is set.
3. **Sign in.** The `--admin` flag adds `org:admin` on top of the scopes that a sign-in normally requests. If you see `This organization doesn't allow signing in without an API key`, repeat the commands and substitute `--scope "org:admin"` for `--admin`. That token manages the organization but cannot call Claude.
4. **Export the token.** From now on, the SDK and `ant` in this shell send it on every call, regardless of the active profile.

The sign-in has a side effect outside this shell. It makes `admin` the CLI's active profile for your other shells as well, so clients there that rely on the active profile can run as an admin until you switch back.

Interactive tokens are short-lived. When calls begin to return 401, run the `export` command again. Should the 401 continue, repeat the `ant auth login` command that you used and then the `export`. When the work is done, clean up by undoing what the sign-in changed, including the active profile.